**Q: My manager asked me to sketch the architecture for running Claude Managed Agents in our own infrastructure. What are the moving parts, and who do I ask to get started?**

Draw three boxes that your team operates: the self-hosted Claude Managed Agents server, the database behind it, and the sandboxes. Then add workers, which are the programs that connect the first box to the third. A worker takes work from the server and runs the agent's shell and file tools inside a sandbox.

To get started, contact your Anthropic account team and request access to self-hosted Claude Managed Agents. If you belong to a Claude Console organization that already has access, sign in to the Claude Console and switch to that organization.